On a solar installer's Go dashboard, a site-forecast function takes a place and an optional temperature unit. The engineer wants to tell Claude that the place is mandatory, that only two units exist, and what each field means.

The tool runner in the Claude API's Go SDK (beta) runs tools when Claude calls them, and it generates each tool's input schema from tags on the handler's input struct:

```go
type GetWeatherInput struct {
	Location string `json:"location" jsonschema:"required" jsonschema_description:"The city and state, for example, San Francisco, CA"`
	Unit     string `json:"unit,omitempty" jsonschema:"enum=celsius,enum=fahrenheit,description=Temperature unit"`
}
```

The `json:"..."` tag names each field. Within `jsonschema:`, `required` marks a mandatory field, repeated `enum=` entries list the allowed values, and `description=` explains the field, as in `jsonschema:"required,description=First number"`. A description may also live in its own `jsonschema_description:"..."` tag, which is how `Location` is described above.